Before approving a new add-on for his team, an engineering lead at a design agency asks a simple question: when it looks things up in the component library's docs, where does that text actually come from? He wants to be able to open the same material himself and compare.

For the React Aria plugin in the Claude marketplace, the listing answers this directly. The plugin, which provides tools for browsing the React Aria documentation, uses the React Aria documentation content available at https://react-aria.adobe.com. The lead can visit that address in a browser and read the documentation that the plugin draws on, and he can tell his developers that react-aria.adobe.com is the origin of the content they will be browsing through the plugin.